For a community science fair, Dmitri put up a public scratchpad service with no login. Each new scratchpad gets the next number in sequence and lasts forever, and he has realized that anyone can walk through the numbers and open other visitors' work.

His service is an unauthenticated Model Context Protocol (MCP) server, and those numbers are state handles, the identifiers a creation tool returns for later calls to pass back. With no credentials to check, a handle is necessarily a bearer token: whoever holds it can use it. SEP-2567 (created 2026-03-11, status Final) recommends two measures for this case. Generate each handle with at least 128 bits of cryptographically secure entropy, and bound its lifetime. Dmitri should replace the counter with such values and give scratchpads an expiry. This guidance is non-normative, and authenticated servers are advised instead to validate `(handle, auth_context)` on every call.